Claude Platform's usage report endpoint, `https://api.anthropic.com/v1/organizations/usage_report/messages`, tracks token consumption across a whole organization. Its reports offer detailed breakdowns by model, by workspace and by service tier. The endpoint belongs to the Usage and Cost API, a legacy API supported for Claude Console organizations, and calling it requires Admin API credentials. Claude Enterprise organizations cannot use it. New integrations should use the Usage and Cost Analytics API instead, which is in beta and has more grouping and filtering dimensions.